An unattended overnight run in Claude Managed Agents may hit a tool call that has stopped to ask for approval. With no person observing, the correct reply is `deny`, and the code handling the run must never send a blanket `allow` for all such calls. These pauses can occur under the `auto` policy, which an agent created with the beta header `managed-agents-2026-04-01` can receive through `permission_policy` in the `default_config` of its built-in toolset entry, `agent_toolset_20260401`.

```json
"default_config": { "enabled": true, "permission_policy": { "type": "auto" } }
```